**`tags` in `anthropic_workspace`**

`tags` is a read-only attribute of the `anthropic_workspace` data source in the Anthropic Terraform provider. Its type is Map of String, and it holds the Workspace's user-defined tags as string key-value pairs. One naming rule applies to the keys of this map: a tag key may not begin with `anthropic`.